**One call, five observations: what the Ruby SDK contributes to a Claude request**

Consider a single call made with version 2.0.0 of the Anthropic Ruby SDK:

```ruby
anthropic = Anthropic::Client.new
message = anthropic.messages.create(
  max_tokens: 1024,
  messages: [{role: "user", content: "Hello, Claude"}],
  model: :"claude-opus-5-6",
  request_options: {extra_headers: {"my-header": "example"}}
)
puts(message[:my_undocumented_property])
```

**It has an API version that the code never names.** All Claude API requests use one. The SDK applies the version that was current at the release of its major version, and 2.0.0 is the earliest release on `2026-10-21`. Moving to a newer API version means installing a newer major version of the gem.

**It carries an added header.** `extra_headers` sends a header explicitly, and its siblings `extra_query` and `extra_body` do the same for query and body parameters. A name that matches a documented parameter overrides it, so the hard-coded string here matters: for security reasons these options are for trusted input data alone.

**It borrows a connection.** The client holds an HTTP connection pool of its own, 99 connections by default. With all of them checked out, this request would queue, and the wait would use up part of its request timeout. Since pools belong to instances, most applications should create the client once.

**It may produce a span.** A span is the OpenTelemetry record of one operation. The SDK emits one per request it sends, provided the application has registered an OpenTelemetry tracer provider.

**Its response exposes more than the documented fields.** The last line indexes `message` with a symbol, which reads a property that the documentation does not list.